**The `user` field of a project document**

`user` describes the creator of a document in the response from Get project document content, part of the Claude API's Compliance API. When it is an object, it contains `id`, the user's tagged ID, and `email_address`. The field is null in two cases: the creator's account has been deleted, or the creator is no longer a member of an organization that the key may read.

```json
{
  "user": {
    "id": "user_01WxYzAbCdEfGhJkMnPqRsTu",
    "email_address": "jane.doe@example.com"
  }
}
```